A gardening app asks Claude about local conditions, runs the weather lookup that Claude requested, and now has to build the second request by hand. In the Claude API with thinking on, `messages` needs three entries: the question, the whole assistant message, and a user message with the result.

```json
{
  "messages": [
    { "role": "user", "content": "What's the weather in Paris?" },
    {
      "role": "assistant",
      "content": [
        {
          "type": "thinking",
          "thinking": "",
          "signature": "EqMBCkYICxIM..."
        },
        {
          "type": "tool_use",
          "id": "toolu_01CswdEQBMshySk6Y9DFKrfq",
          "name": "get_weather",
          "input": { "location": "Paris" }
        }
      ]
    },
    {
      "role": "user",
      "content": [
        {
          "type": "tool_result",
          "tool_use_id": "toolu_01CswdEQBMshySk6Y9DFKrfq",
          "content": "20°C, sunny"
        }
      ]
    }
  ]
}
```

The `thinking` block, which stands for the reasoning behind the call, precedes `tool_use` and goes back with its `signature` even though its text is empty here. The `tool_use_id` in the result repeats the `id` of the call.